Questions about quality trends, quality metrics or whether the Standard should change go to one component of Verity by Codacy, a Claude marketplace plugin. (At setup, a project either adopts the team's Standard or writes project rules from a repo profile.) This component draws project quality metrics from accumulated run data and also manages the Standard's evolution suggestions. Its name is `insights`.